**I always use `curl -J` to keep the server's file name. Why doesn't it work on Compliance API downloads?**

The `-J` option (`--remote-header-name`) normally saves a download under the name in `Content-Disposition`, but it doesn't read the `filename*` form. File downloads from the Claude Enterprise Compliance API send every name that way, as `filename*=utf-8''<percent-encoded filename>`. Name the file yourself with `--output`, for example `--output "dashboard_mockup_v1.pdf"`.

In a script, you can read the `filename` field from the chat messages response or from Get file metadata, or you can decode `filename*` from the header. Whichever you choose, treat the name as untrusted before it becomes an output path.